A support team's Go tool sends the same large product manual to Claude with every question. Questions arrive far apart, so Rosa wrote a timer that fires dummy requests to keep the cached manual alive. She also splits the biggest manuals into parts because they don't fit in one request.

Two August and September 2025 releases of the Anthropic Go SDK (anthropic-sdk-go) are relevant. Version 1.10.0 (2025-09-02) made the 1 hour TTL cache control generally available. TTL means time to live, the period that a cached entry lasts, so the one-hour option is the alternative to her timer.

For the oversized manuals, version 1.9.0 (2025-08-12) added the `context-1m-2025-08-07` beta. The two differed in status: the 1 hour TTL became generally available, while `context-1m-2025-08-07` was added as a beta. Upgrading to 1.10.0 brings in both releases.